Halfway through fixing a billing bug, Kwame needs Claude Code to dig through dozens of files to learn how invoices are numbered. Last time he asked for a search like that, the file contents filled his conversation, though he wanted only the answer.

Subagents are built for this: they offload work to an isolated context. A subagent runs its own loop and returns a summary, which keeps the main session from bloating. Kwame or Claude can spawn one on demand.

It starts fresh, with its own system prompt, the full content of skills listed in its `skills:` field, CLAUDE.md and git status, and whatever the lead agent passes in the prompt. The built-in Explore and Plan agents start without CLAUDE.md and git status. A fork differs, loading the parent's conversation so far, system prompt and tools. Subagents suit work that doesn't need the full conversation.